Returning passages from a tool is the one delivery method for search results that works across both Claude products that support them. Placing the passages straight into a user message, which suits pre-fetched or cached content, works in only one of the two. The product with both options for `search_result` blocks is the Messages API. Managed Agents is the product limited to tool results.